**Worked example: framing a Kafka or SQS decision with `/architecture`**

Suppose a team must pick an event bus and turns to the `/architecture` skill from Anthropic's Engineering plugin. The skill's output is an Architecture Decision Record (ADR), a document that follows a set template.

The team first prepares its input. The skill advises stating constraints upfront because they shape the answer, and it offers "Must handle 10K rps" and "We need to ship in 2 weeks" as models. It also asks for non-functional requirements, holding that latency, cost, team expertise and maintenance burden count as much as features do. The team therefore writes down its limits and its position on those four concerns before it asks.

The record begins with a title line in the form "ADR-[number]: [Title]". The Status field accepts Proposed, Accepted, Deprecated or Superseded, and this team's draft uses Proposed because nobody has signed off yet. A Date follows, and then Deciders, which lists who needs to sign off.

```markdown
# ADR-[number]: Kafka or SQS for our event bus

**Status:** Proposed
**Date:** [Date]
**Deciders:** [Who needs to sign off]
```

Under Options Considered, each technology gets its own block:

```markdown
### Option A: Kafka
| Dimension | Assessment |
|---|---|
| Complexity | [Low/Med/High] |
| Cost | [Assessment] |
| Scalability | [Assessment] |
| Team familiarity | [Assessment] |

**Pros:** [List]
**Cons:** [List]

### Option B: SQS
[Same format]
```

Kafka and SQS are thus judged on identical dimensions: complexity on a Low/Med/High scale, then cost, scalability and team familiarity. Lists of pros and cons come after each table. The bracketed cells stay empty in this example, since their values depend on the team's own constraints.